A permission prompt comes before Claude touches any app on your computer, and you must approve it for the work to continue. You see it after starting a session in Cowork or Claude Code within Claude Desktop and giving Claude a task that needs one of your apps, for instance an internal dashboard with no connector. This is how a task begins with computer use, after its toggle is on; the capability is in beta for Pro, Max, and Ultra plans on macOS and Windows.